**Midway through a Claude API cost audit, the fetch of Anthropic's Pricing page failed. Can billing data stand in for it?**

Yes, if your organization has a credential for the Usage and Cost Analytics API (individual accounts have none). You can derive an effective realized rate, meaning what you paid per token in practice. Read `GET /v1/organizations/analytics/cost` and `GET /v1/organizations/analytics/usage` over the same date range, then divide each cost amount by the token count that matches it:

```
realized rate (cents per token) = /cost amount (cents) / matching /usage token count
```

The cost amounts are in cents, so convert them before you quote dollars. Remove the rows for the `priority` service tier first, because their token cost reads zero. Your audit report should also say that the Pricing fetch failed.